**Memory versions in Claude Managed Agents**

A memory version is an immutable snapshot in Claude Managed Agents (beta), with an ID that begins `memver_`. A memory store is workspace-scoped persistent memory that survives across sessions, and each text document inside it is called a memory. One version is recorded for every mutation of a memory. These snapshots have two jobs: auditing what changed in a store and rolling a memory change back.